# Support Reply: "Does This Setting Leave Anything Behind?"

**Ticket.** A developer enabled tool result clearing on the Claude API with the edit below and asked what old tool material Claude can still see after the prompt passes 30,000 input tokens.

```json
{
  "type": "clear_tool_uses_20250919",
  "trigger": {"type": "input_tokens", "value": 30000},
  "keep": {"type": "tool_uses", "value": 3},
  "clear_at_least": {"type": "input_tokens", "value": 5000},
  "exclude_tools": ["web_search"]
}
```

**Reply.** Tool result clearing is a strategy of context editing, a beta feature enabled with the header `context-management-2025-06-27`. Apart from the three newest tool use/result pairs that `keep` protects, four kinds of content can remain under your configuration.

1. **Everything from `web_search`.** You named it in `exclude_tools`, and a tool on that list never has its uses or its results cleared. The list is empty unless you fill it, and it exists to preserve context that matters.

2. **Claude's own tool calls.** You didn't set `clear_tool_inputs`, so it is `false`. The strategy then removes results only, and the calls that Claude made stay visible with their parameters. That option is the one that decides whether parameters go along with results.

3. **Calls answered with `status: "running"`.** If your application answered a tool call with that status, the call and its results stay. No value of `trigger`, `keep`, `clear_at_least`, `exclude_tools` or `clear_tool_inputs` changes this.

4. **The whole history, on some requests.** Your `clear_at_least` asks for a minimum of 5,000 tokens. When less than that can be cleared, the API doesn't apply the strategy, even though the prompt is over the threshold. This option has no default, and its purpose is to help you judge whether a clearing is worth breaking your prompt cache.